**Q: I cloned Anthropic's claude-cookbooks repo and found a folder called `managed_agents/mongodb_on_cma`. What is it for?**

It is setup boilerplate for one cookbook, "Fraud Review Agent with MongoDB Atlas and Claude Managed Agents". Claude Managed Agents is Anthropic's hosted runtime for stateful, tool-using agents, and the cookbook is a notebook that builds a fraud-review agent on top of it. The `mongodb_on_cma` package holds only the pieces that the notebook imports rather than the pieces you are meant to read. Its Python modules are `config.py`, `embeddings.py`, `tools.py`, `ap2_mandates.py` and `seed.py`. Next to them sits a `self_hosted_sandbox/` directory, which contains a Docker image and is not a module.